**Finding the cost code a user put on a cloud session**

In an eligible Claude Enterprise organization, a user can label a remote session with something like a cost code, provided that the user owns the session and it sits outside any project. To read those labels through the Claude Compliance API, call either remote session endpoint: the list at `GET /v1/compliance/apps/sessions/remote` or the transcript at `GET /v1/compliance/apps/sessions/remote/{session_id}/messages`. Each one delivers the labels in an object named `tags`, for example `{"cost_code": "CC-4410"}`, formatted the same way as the `tags` object on a chat.